**A conversation about the Security posture allowlist rule**

Priya was setting up alerts in the team's security information and event management (SIEM) system from Compliance API Activity Feed data. She showed Tomas the sample query for unexpected editors of Security posture attestations:

```sql
type == "org_security_control_attestation_updated"
AND actor.type != "system_actor"
AND NOT (actor.type == "user_actor" AND actor.user_id IN allowed_user_ids)
```

**Tomas:** What sets it off?

**Priya:** An attestation being recorded, changed, saved again, or cleared by any actor that is neither a `system_actor` nor a `user_actor` on our list. The list, `allowed_user_ids`, lives in the SIEM.

**Tomas:** Email addresses would be easier to maintain.

**Priya:** `actor.email_address` is the address the person had when the activity was recorded. The list is keyed on `actor.user_id` for that reason.

**Tomas:** Could we spot automatic changes by `actor.service`, and filter to the `action` values we know?

**Priya:** New values can appear in these fields. Automatic changes are identified by `actor.type`, not by the value of `actor.service`. We also keep activities whose `control`, `action`, or `status` we have not listed, since a new `action` value can record an acceptance.

**Tomas:** How do we prove it fires?

**Priya:** We ask someone who is able to attest but is not on the list to attest to a control and then clear it. The control should have no attestation and a result that nobody relies on, because the attestation can change that result until it is cleared. Then we wait: both activities can take a while to reach the Activity Feed.